Claude Mythos 5 lists two cutoff dates, and they coincide: its training data cutoff is January 2026 and its reliable knowledge cutoff is also January 2026. The second term means the date through which a model's knowledge is most extensive and reliable. For comparison, Claude Mythos 5 was released on June 9, 2026, several months after both cutoffs.